`microsoftAuthBroker: required` is a Claude Desktop setting that a Claude apps gateway policy can carry in its `desktop` block in `gateway.yaml`. Claude Desktop releases older than the `required` value interpret it as `disabled`. Set it only once every member's Claude Desktop supports the value. The gateway server also needs Claude Code v2.1.281 or later for this value.

```yaml
managed:
  policies:
    - match: {}
      desktop:
        microsoftAuthBroker: required
```